**Keeping a GitHub agent off the `gh` CLI**

A Claude Agent SDK agent connected to the GitHub Model Context Protocol (MCP) server may still have a second route to GitHub: the Bash tool, through which it could call `gh`. Setting `allowed_tools=["mcp__github"]` does not close that route. The Python examples in the Claude Cookbook's observability agent notebook (September 12, 2025) close it by blocking Bash along with the subagent tool `Agent` (`Task` before claude-agent-sdk 0.2), `WebSearch` and `WebFetch`, using `disallowed_tools`:

```python
options = ClaudeAgentOptions(
    allowed_tools=["mcp__github"],
    disallowed_tools=["Bash", "Agent", "WebSearch", "WebFetch"],
)
```